**Q: I already have a thread's ID in the beta Managed Agents API on Amazon Bedrock. I'm assuming I can fetch just that thread without listing them all, as long as I also pass the session ID. Correct?**

Yes. Anthropic's beta Managed Agents API for Amazon Bedrock has an endpoint named Get Session Thread that retrieves a single thread:

```
GET /anthropic/v1/sessions/{session_id}/threads/{thread_id}
```

Both identifiers go in the path: `{session_id}` names the session, and `{thread_id}` names the thread within it. The method is GET, and nothing follows the thread ID. Dropping the final `/{thread_id}` segment gives a different endpoint, List Session Threads, which lists the session's threads instead of retrieving one.